Dmitri's agent reviews loan applications one after another in a single conversation. The history keeps growing, yet he wants the agent to retain some record of the applications that it has already decided.

The Claude API offers two trigger-based edits in `context_management.edits`, and both fire once accumulated results push the history over the trigger. Tool use clearing (`clear_tool_uses_20250919`) removes older tool results and leaves a short placeholder. Server-side compaction (`compact_20260112`) summarizes the older turns instead of dropping them, so the model keeps a compressed account of work that it already completed.

Compaction suits Dmitri's case. He passes these arguments to `client.beta.messages.create` in the Python SDK:

```python
betas=["context-management-2025-06-27", "compact-2026-01-12"],
context_management={"edits": [{"type": "compact_20260112"}]},
```

With no trigger set, it fires at the default of 150K input tokens.